**`allowed_domains`: crawler access and `allowed_hosts`**

`allowed_domains`, the list of the only hosts that `web_search` or `web_fetch` can reach, faces two checks beyond format in Claude Managed Agents (beta header `managed-agents-2026-04-01`). First, the API rejects a listed domain that Anthropic's crawler is not allowed to access. Second, in a cloud environment with `limited` networking, session create and session update compare the list with the environment's `allowed_hosts`. An enabled web tool's entry that is not within `allowed_hosts` causes a 400 error, which is fixed by adding the host there or removing the entry.